Two accounts in a customer success manager's book have moved in opposite directions. Users at the first are suddenly signing in far more often, while users at the second have gone noticeably quieter. She needs to decide how to respond to each.

Login frequency is a 1st-party product signal in the Common Room plugin's "Common Room Signal Types — Interpretation Guide," a reference file for its account-research skill. A login frequency spike is read as increased engagement, and the recommended response is to follow up to understand why it happened. A login frequency drop is read as a risk of disengagement or churn, meaning the customer may leave, and the guide says proactive outreach is needed. For the busy account she asks what is driving the change. For the quiet one she makes contact first, without waiting for the customer to raise a problem.